An elevator-maintenance firm has an older dispatch tool pinned to `claude-sonnet-4-6` and a new technician assistant planned for `claude-opus-5-6`. Both would benefit from storing service bulletins once instead of resending them, and the developer wants to know if the older tool must be upgraded first.

No upgrade is required, since both models appear among those supported by the Claude Files API, the feature that stores a file and returns a `file_id` for later requests. Its supported models include `claude-fable-5-2`, `claude-mythos-5-2`, `claude-opus-5-6`, `claude-sonnet-5-6`, and `claude-haiku-5-5`. Earlier models are covered as well, among them `claude-haiku-4-5-20251001`, `claude-sonnet-4-6`, and `claude-opus-4-5-20251101`.

File type adds one condition: a `file_id` works in a Messages request on models that support that type. All current Claude models support images, while model support for PDFs is specified with the PDF feature, so the developer checks it for bulletins in that format.